# Worked example: following a plugin release through the Claude directory

Priya maintains a plugin that is listed in the Claude directory and contains two skills, a hook, and an MCP server. She has rewritten one of the skills.

**Pushing the change.** She pushes to the branch the directory tracks for her plugin. The directory picks up the commit, repeats the validation and security scan from her first submission, and lists the outcome as a new version on the plugin's page in the developer portal.

**Waiting on review.** The new version is held for a reviewer. Her listing stays up, because a held version, like one that doesn't pass, leaves the last published version in service until a newer one is published.

**Checking the rollout.** After the version is published, Priya opens the plugin's **Usage** tab and matches each question to a group of figures:

- *Have accounts moved over?* **Versions** gives the share of accounts on each version.
- *Is the rewritten skill being used?* **Components** counts how often every skill, command, agent, hook, and MCP server is used.
- *Did anything break?* **Quality** lists load errors by Claude Code version, along with tool calls, error rate, and latency for each MCP server.
- *Are people staying?* **Reach** covers installs, active accounts, and retention, and separates installs by surface and by where they came from, for example the **Discover** tab.
- *Does the listing turn visitors into installs?* **Directory funnel** shows listing views, install clicks, and installs.